Storing information in one conversation and consulting it in another became possible for Claude through a tool that Anthropic launched in beta on September 29, 2025. As of February 17, 2026, that tool no longer required a beta header. On the Claude API it goes by the name memory tool.